**Per-template capabilities in Enterprise custom roles**

Every Claude artifact template, the starting point users pick when creating an artifact, has its own capability in custom roles on Enterprise plans. That lets an admin restrict a template to specific departments. The Design template and standalone Claude Design are controlled by two different capabilities, Design and Claude Design [standalone].